Pulling, cleaning and joining messy data from several systems is what slows business users down, in Prophecy's account, even when they already know which accounts matter and where the numbers break. The company's claim is that this whole stretch, from raw data to finished analysis and reports, can be handled without leaving a conversation in Claude. The plugin it offers for the job is Prophecy DataGPT.